**Q: Accept rates are nice, but I want to know if Claude Code changes how much code we ship. Can anything measure that, and can every customer use it?**

Contribution metrics, a Claude Code analytics feature in public beta, are built for this. They help Team and Enterprise organizations measure the effect of Claude Code on engineering velocity. The feature connects to your organization's GitHub account and tracks code shipping activity both with and without Claude Code, so you can see where it makes a difference. Not everyone qualifies. GitHub Cloud is required, Claude Console users can't use contribution metrics, and neither can organizations that have zero data retention (ZDR) enabled for Claude Code.